A legal-drafting app offers free sample summaries that the company wants to cover itself. The developer reuses a law firm's access token and sets `bill_to: "self"`. The Claude API returns 400 `invalid_request_error`. Later, a bug pairs one firm's token with a different firm's user profile, and the same 400 appears.

Both failures come from linked billing, a beta feature in which a customer's Claude organization is tied to a user profile in the app and pays for requests. A customer's access token can't be combined with `bill_to: "self"`, and it can't name another user profile. Neither error carries an error code.

For the free samples, the app should authenticate as its operator service account, the service account that operates the OAuth app. For requests made with a firm's token, it should name only that firm's profile.